Engineers in a robotics lab connect Claude to tool servers of all kinds, some running on their own laptops. The lab's screening service chokes on a `localhost` address, and it treats calls with no address as harmless.

That address is `origin`, a `tool_info` field in Inference hooks tool call frames (Claude Enterprise only). It appears on some third-party tools and gives the scheme, host, and non-default port of the server's URL. It can be a private or local address, `localhost` included, so the lab's AI security server must handle those. An absent `origin` means unknown, not safe, and the shortcut for missing addresses should go.

Every tool that has `origin` also has `verified_origin`. It is `true` only when Anthropic connects to the server itself. A value of `false` means only that Anthropic hasn't confirmed the origin, so the service shouldn't read more into it than that.